The runtime phase of the REST API + WebSockets pattern, in the Zoom plugin's guide "Retrieve Meeting Details and Subscribe to Events", has three steps. Step 1 calls `GET /meetings/{meetingId}` to get meeting details, using the `zoom-rest-api` skill. Step 2 connects to `wss://ws.zoom.us/ws?subscriptionId=...` and authenticates with a Server-to-Server (S2S) OAuth access token, using the `zoom-websockets` skill. Step 3 receives events over the WebSocket and filters them by meeting ID in the message handler.